# Worked example: a file disappears from a redirected Documents folder

Marta uses Claude Desktop on third-party (3P) on Windows. Her Documents folder is redirected to a file server, and Windows keeps it available offline through the Offline Files feature. She attaches a subfolder to a task as a workspace folder and asks the agent to update and rename `budget.csv`. When the task ends, the file is gone from her computer and from the server, although she never approved any deletion.

**What happened.** In a network folder kept offline by Offline Files, a shell command that the agent runs to rename or save a file can delete the file instead. The deletion can hit both the local computer and the file server, and it does not depend on the user having approved deleting files. For tasks, such folders should not be attached.

**How she looks for the contents.**

1. She opens the same folder in File Explorer and checks for a new file with an unfamiliar name.
2. Nothing new shows, so she turns on **Hidden items** under **View**.
3. A file that she does not recognize appears. A file like this can hold the latest contents of the missing one.
4. She finds her data in it and copies it to the original name, `budget.csv`.

**What she does for the next task.** Marta puts the input files in a folder on the computer's `C:` drive and attaches that folder. After the agent finishes, she copies the results to the network folder herself.